**New to this provider, so checking my reading: the `internal` and `none` storage choices on `anthropic_beta_workspace` don't have any fields to fill in, right?**

Right. In the Anthropic Terraform provider, `inference_data_privacy` on the `anthropic_beta_workspace` resource has two storage attributes. `safeguards_storage` sets where the data retained by Anthropic's safeguards systems goes, and `transcripts_storage` sets where copies of transcripts and their cases (Anthropic's safety findings about those transcripts) go. Each one offers the nested attributes `external`, `internal` and `none`.

For both storage attributes, the schema lists no arguments under `internal` or under `none`. Only `external` has an argument of its own, the optional string `external_storage_id`, which names the External Storage to attach.